Scheduled work in Slack may keep running after its Claude Tag session is gone. Deleting a session with the Compliance API's beta endpoint (Enterprise plan, API enabled) leaves in place any routine that runs in the session. Three outcomes are possible for that routine: it carries on in a new session, it is paused, or it is turned off. To see a channel's routines after such a deletion, open the **Scheduled work** tab.